**Three calls came back in one Claude turn. Do I owe three verdicts?**

*Claude asked for a calendar lookup, a web search, and an email send in a single response. How many answers does my Inference hooks service return?*

One. Inference hooks, available only to Claude Enterprise organizations, has Anthropic call your AI security server, the HTTPS service that returns allow or deny verdicts. When Claude produces tool calls, they arrive listed together in a single tool call frame, and your verdict applies to that frame as a unit. Allowing the lookup and the search while denying the email isn't possible.

The frame is posted to the endpoint that already receives prompt frames. Its headers, signature, and top-level fields follow the same pattern, so your existing verification code handles it.